**`query()` with `append` under an active output style**

`query()` in the Claude Agent SDK, called with the `claude_code` preset plus `append`, layers session-specific instructions on an output style, a saved file that shapes Claude's behavior. The output style must already be active, via `/config` or settings. This TypeScript example assumes a Code Reviewer style is active and sets the focus for one review without changing the saved style:

```typescript
import { query } from "@anthropic-ai/claude-agent-sdk";

const messages = [];

for await (const message of query({
  prompt: "Review this authentication module",
  options: {
    systemPrompt: {
      type: "preset",
      preset: "claude_code",
      append: `
        For this review, prioritize:
        - OAuth 2.0 compliance
        - Token storage security
        - Session management
      `
    }
  }
})) {
  messages.push(message);
}
```